# Launch readiness review: an overnight data agent on two platforms

A team plans to ship one agent with async tools on both first-party Claude Managed Agents and Claude Platform on AWS. Async tools are in beta under the header `managed-agents-2026-04-01`. The agent relies on MCP Tasks, which are MCP calls that can run past the usual tool time limit. The reviewer raised five items.

1. **Feature list: approved.** The plan uses scheduled deployments, subagents, defined outcomes, MCP servers and OpenTelemetry spans. All work with async tools, as do permission policies, session budgets, advisors, workflow runs and web fetch.

2. **Sandbox and webhooks: conditional.** The self-hosted sandbox is supported once its worker is updated. Session webhooks are supported, but a call might get no webhook, so the plan can't count on one per call.

3. **AWS schedule: change required.** The plan sends one message at 20:00 and expects a nine-hour task to report back. On Claude Platform on AWS, reauthentication is required 6 hours after the last user event, here 02:00. The session would go idle with an error, and the script would not get the result. Send a `user.message` before then. Also move the task from the subagent to the primary thread, because that message doesn't reauthenticate a subagent's thread.

4. **Session reuse: change required.** The first-party deployment keeps one session alive all week. A session that is several days old can require reauthentication, with the same idle error and lost result. Start each long task in a new session.

5. **Outcome step: change required.** The client sends `user.define_outcome` whenever it next handles the session. At `requires_action` that event gets a 400 error. Sent while the session is `running`, it waits for the turn to end, just as the outcome evaluation does.